"Draft 11 field updates, nothing saved" is the last step of an Anthropic demo in which a user says "Show me the changes before saving." There Claude, on "Opus High," reads a week of Gong call transcripts and prepares Salesforce opportunity updates for next steps, notes, methodology and competition. Two related demos produce an account brief ahead of a call, drawing on Salesforce and Slack, and a quarterly business review (QBR) deck from Salesforce exports. The three make up the sales sample tasks on the Claude product overview page.